"Does Anthropic expect a particular ID format?" asks a developer whose trail-conditions writer serves a network of mountain huts from plain VMs. The examples he has seen contain `/ns/` and `/sa/`, and his SPIRE entries contain neither.

SPIFFE ID paths are defined by the operator, so nothing needs renaming. For Workload Identity Federation with the Claude API, the federation rule's `subject_prefix` matcher should reflect whichever scheme the registration entries really use. Two schemes are common. `spiffe://<trust-domain>/ns/<namespace>/sa/<service-account>` is the default emitted by the `ClusterSPIFFEID` resource in spire-controller-manager. `spiffe://<trust-domain>/host/<hostname>/<service>` is common for VM and bare-metal workloads. The developer reads the SPIFFE ID from his own registration entry and writes `subject_prefix` to fit it, either as the exact value or as a prefix ending in `*`.